**Q: Testing the Agent SDK shopping runtime in commerce-agents: what do I run, and does it need a key?**

Run this command, which needs no credentials:

```bash
pytest shopping-agent/runtime-agent-sdk/tests
```

The suite for `shopping_agent_sdk`, the package that puts the shopping agent of `anthropics/commerce-agents` on the Claude Agent SDK, calls the registered tools in-process. It also compares the tool surface that the package registers with `shopping_agent.tools.registry`, where the core agent's tool contracts are defined. According to the package's README, that comparison means the package cannot drift behind the core.